A bioinformatics core manager maintains a shared set of RNA sequencing commands for several labs. A colleague mentions that a newer release of the pipeline is out, and she wonders whether she can simply swap the version number and carry on.

Her commands come from the nf-core/rnaseq reference page in the nextflow-development skill, which is part of the Bio-Research plugin in Anthropic's knowledge-work-plugins GitHub repository. That page is pinned to version 3.22.2, and its run commands carry the flag `-r 3.22.2`.

The page gives a two-step procedure for moving to a new version. First, check the releases page at https://github.com/nf-core/rnaseq/releases for breaking changes. Then update the version in the commands. Official documentation for the pinned version is at https://nf-co.re/rnaseq/3.22.2/, and the pipeline's code is at https://github.com/nf-core/rnaseq.